Noor works at a startup that reaches Claude through Google Cloud (Anthropic managed). She has the `gcloud` command line tool and a project, and she wants to view one of her organization's encryption key records by its ID.

The beta Get External Key endpoint retrieves a single external key config, a CMEK key record in the caller's organization. On Google Cloud (Anthropic managed), the request goes to `claude.googleapis.com`, and the Bearer token is a gcloud access token:

```bash
curl https://claude.googleapis.com/v1/projects/$ANTHROPIC_GOOGLE_CLOUD_PROJECT/locations/global/claudeOrganization/invoke/v1/organizations/external_keys/$EXTERNAL_KEY_ID \
    -H 'anthropic-version: 2026-10-21' \
    -H "Authorization: Bearer $(gcloud auth application-default print-access-token)"
```

The usual path, `/v1/organizations/external_keys/{external_key_id}`, follows a prefix that names her project, the `global` location and `claudeOrganization/invoke`. Noor sets `ANTHROPIC_GOOGLE_CLOUD_PROJECT` and `EXTERNAL_KEY_ID`. The shell then runs `gcloud auth application-default print-access-token` and places its output in the `Authorization` header.